**The `tools` option of `client.beta.environments.work.worker(...)`**

`tools` is an option of `client.beta.environments.work.worker(...)` in the Anthropic TypeScript SDK. It is a factory, called once per claimed session with that session's tool context. The worker accepts the same tool type as `client.beta.messages.toolRunner`, so the default tools can be filtered or extended. This example drops `grep` and adds a custom tool, `myZodTool`:

```ts
import { betaZodTool } from "@anthropic-ai/sdk/helpers/beta/zod";
import { betaAgentToolset20260401 } from "@anthropic-ai/sdk/tools/agent-toolset/node";

client.beta.environments.work.worker({
  // ...
  tools: (ctx) => [...betaAgentToolset20260401(ctx).filter((t) => t.name !== "grep"), myZodTool],
});
```